**`/v1/messages/batches`: create, list and delete**

`/v1/messages/batches` is the base path of the Claude Message Batches API. A `POST` to it sends a batch of Message creation requests. A `GET` to it lists all Message Batches within a Workspace, returning the most recently created batches first. A `DELETE` to the path with a batch's ID appended deletes that Message Batch.

```
POST   /v1/messages/batches
GET    /v1/messages/batches
DELETE /v1/messages/batches/{message_batch_id}
```